**`$.env` and `$.mcp` in the Claude Code mods API**

`$.env` and `$.mcp` are two namespaces of the mods API, which a Claude Code mod's hooks receive as `$`. `$.env` handles environment variables through two methods, `get` and `set`, and the variable's name has to be written as a string literal in the call. `$.mcp` has a `call` method, which calls a tool on an MCP server that is connected.